**Comparison: how the finance plugin's six connector categories are covered**

Anthropic's knowledge-work-plugins repository on GitHub contains a finance plugin whose files refer to tools by category placeholder instead of by product name. The six categories differ in how many MCP servers the plugin includes for them. An included server is one that comes with the plugin, and an "other option" is a product listed as an alternative for that category.

| Category | Placeholder | Included servers | Other options |
|---|---|---|---|
| Data warehouse | `~~data warehouse` | Snowflake, Databricks, BigQuery | Redshift, PostgreSQL |
| Email | `~~email` | Microsoft 365 | None listed |
| Office suite | `~~office suite` | Microsoft 365 | None listed |
| Chat | `~~chat` | Slack | Microsoft Teams |
| ERP / Accounting | `~~erp` | None | NetSuite, SAP, QuickBooks, Xero |
| Analytics / BI | `~~analytics` | None | Tableau, Looker, Power BI |

Data warehouse has the longest list of included servers, with a caveat. The Snowflake and Databricks entries are placeholders whose MCP URL is not yet configured, and BigQuery is the only one of the three without that mark.

Email and office suite are alike in both columns. Microsoft 365 is the server for each, and neither has a listed alternative. Chat also has one included server, Slack, but it differs from those two in naming an alternative, Microsoft Teams.

ERP / accounting and analytics / BI are the two categories with nothing included. The plugin's CONNECTORS.md gives the same note for both: "no supported MCP servers yet". Products in these two categories appear only as other options, four for ERP / accounting and three for analytics / BI.